A product owner for a checkout team learns that nothing places test orders on the site overnight. She has no time to build that this quarter and asks whether setup must wait until it exists.

The fictional run1-webshop `STACK.md` in anthropics/oncall-kit shows that a gap can be explicitly accepted for now at the Interview, the setup's Phase 2. Its Gaps section reads:

```markdown
- No synthetic-checkout probe connected → the sitrep reports real-traffic
  signals only; quiet-hours degradation may be detected late. Accepted for
  now (Interview, 2026-06-02).
```

A synthetic-checkout probe would exercise checkout artificially. Without one, the sitrep, or situation report, covers only signals from real traffic, so degradation in quiet hours may be detected late. The example names that risk and records where and when the decision was made.